**I typed the project number as an integer and the dates as Unix epoch numbers in my model for the Google data controls response. Is that correct?**

Both types should be strings. The Claude API's beta Update Google-Managed Project Data Controls endpoint returns `project_number` in quotes even though it consists of digits. The `updated_at` field and the `expires_at` fields are timestamp strings, not epoch numbers. Two lines from the example response show the formats:

```json
"project_number": "123456789012",
"updated_at": "2019-12-27T18:11:19.117Z"
```

You will find `updated_at` at the top level of the object. The `expires_at` field appears in entries of `retired_keys` under `cmek` and of `retired_buckets` under `storage`, written in the same form, `"2019-12-27T18:11:19.117Z"`.